**Decision guide: which Claude Cowork feature fits your sales prep?**

Claude Cowork offers several features around sales calls. Two are skills from the Sales plugin, invoked by slash name, and two are ways to stop rebuilding the setup each time.

**You have a specific call coming up.** Choose `/call-prep`. It assembles account context, attendee research and a suggested agenda. The skill comes structured to read the opportunity, the transcripts and the plan, and its output is a sheet you can scan in the minute before you join.

**You need to learn about a company or an individual.** Choose `/account-research`. It researches a company or person and gives back actionable sales intel.

**You prep calls regularly.** Create a project from your working folder, the folder on your machine that holds the account's files and receives the sheets Claude writes. The project keeps account context, instructions and memory attached.

**You want prep waiting before the meeting reminder fires.** Use a scheduled task, which runs work at set times. Either ask Claude to set one up or open Scheduled in the sidebar. A request can read:

```
Set up a scheduled task for every weekday at 7:30am: run /call-prep for each external meeting on today's calendar and write each sheet to the matching account's calls folder under Accounts.
```

With that task active, each morning's run builds a sheet for every external call on that day's calendar.

| Need | Feature |
|---|---|
| Sheet for a call | `/call-prep` |
| Intel on a company or person | `/account-research` |
| Context that stays attached | Project |
| Sheets every weekday morning | Scheduled task |